scANVI, the semi-supervised integration model in the scvi-tools skill of Anthropic's bio-research plugin, takes its cell type labels from `adata.obs`, for example from a `cell_type` column. Data may be only partially labeled, and in that case the unlabeled cells are marked "Unknown". The skill's integration reference inspects the label counts, copies the column, and shows the marking step as a commented line.

```python
print(adata.obs["cell_type"].value_counts())

adata.obs["cell_type_scanvi"] = adata.obs["cell_type"].copy()
# adata.obs.loc[unlabeled_mask, "cell_type_scanvi"] = "Unknown"
```